**`ANTHROPIC_ENVIRONMENT_KEY` stays on the host**

`ANTHROPIC_ENVIRONMENT_KEY` is present in the environment of a Claude Managed Agents (beta) spawn script, but it does not travel into the self-hosted sandbox. The worker inside authenticates with the work item's secret. Whether the script uses `docker run` or another launcher, it passes exactly five variables and never its whole environment:

```bash
exec docker run --rm \
  -e ANTHROPIC_SESSION_ID -e ANTHROPIC_WORK_ID \
  -e ANTHROPIC_ENVIRONMENT_ID -e ANTHROPIC_BASE_URL \
  -e ANTHROPIC_WORK_SECRET \
  -v "/host/outputs/$ANTHROPIC_SESSION_ID":/workspace \
  your-image
```